A greenhouse controller lets Claude Opus 5.6 open irrigation valves through a tool. Its developer inspects the result only after the whole streaming loop has finished, and by then a questionable valve command has already run.

With the beta tool runner in the TypeScript SDK (`client.beta.messages.toolRunner` with `stream: true`), the check belongs inside the outer loop, which yields one stream per turn. Once a turn's events are consumed, `finalMessage()` returns the complete message, and the runner has not yet executed that turn's tools. Leaving the loop at that line, with `break` or `throw`, means those tools never run.

```typescript
for await (const messageStream of runner) {
  for await (const event of messageStream) {
    // display events
  }
  const message = await messageStream.finalMessage();
  // decide here, before the valve tool executes
  if (message.stop_reason === "refusal") break;
}
```

Other `stop_reason` checks, such as a tool call cut off by `max_tokens`, go at the same spot.